A live-captioning dashboard has a dispatcher that looks at an object's type to decide whether it is a streaming reply from Claude. Since the upgrade of the `anthropic` Python SDK to 1.x, replies opened with `client.messages.stream()` fall into the wrong branch.

In 0.x a compatibility shim let `isinstance(x, anthropic.Stream)` and the `AsyncStream` check match those objects, with a `DeprecationWarning`. Both the shim and the warning are gone in 1.x, so the check returns `False`. The classes to test for are `anthropic.lib.streaming.MessageStream` and `AsyncMessageStream`:

```python
# Before (0.x)
isinstance(x, anthropic.Stream)

# After (1.x), for client.messages.stream() objects
from anthropic.lib.streaming import MessageStream
isinstance(x, MessageStream)
```

Asynchronous code checks for `AsyncMessageStream` in the same way. A check against `Stream` stays only where the value really is a raw stream from `create(stream=True)`.